**Pairing Session: Reading an Agent and Its Sandbox in Terraform**

Priya opened the quickstart configuration for the Anthropic Terraform provider (beta) and pointed at the first resource, trimmed of its description.

```hcl
resource "anthropic_beta_environment" "sandbox" {
  name = "quickstart"

  config = {
    cloud = {
      networking = {
        limited = {
          allow_package_managers = true
        }
      }
    }
  }
}
```

"What does this give a Claude Managed Agents agent?" Tomas asked.

"A place for its tools to run, which is an isolated cloud container," she said. "Networking is limited and package managers are allowed, so the container reaches package registries and code hosts and nothing else."

He scrolled to the agent.

```hcl
resource "anthropic_beta_agent" "assistant" {
  name = "quickstart-assistant"

  model = {
    id = "claude-opus-5-6"
  }

  system = "You are a concise, careful assistant."

  tools = [
    {
      agent_toolset_20260401 = {
        configs = [
          { web_search = { enabled = false } },
          { web_fetch = { enabled = false } },
        ]
      }
    },
  ]
}
```

"So an agent is a model, a system prompt and tools in one resource. What is `agent_toolset_20260401`?"

"The built-in toolset. Its `configs` list is where you turn off individual tools."

"Why turn off web search and web fetch? They sound useful."

Priya went back to the environment block. "Limited networking covers those two tools as well. This environment lists no `allowed_hosts`, so a search would return no results and a fetch would return no pages. The quickstart disables both for that reason."